**What should our internal npm mirror carry for Claude Code?**

*I maintain our company's npm registry mirror. I added `@anthropic-ai/claude-code`, but developers say `claude` can't find its native binary after installing. What did I miss?*

Probably the platform packages. `@anthropic-ai/claude-code` is the meta package, and the native binary arrives separately as a per-platform optional dependency, such as `@anthropic-ai/claude-code-darwin-arm64`. A corporate mirror lacking those packages is one cause of the binary not being found after an npm install.

Make sure your registry mirrors all eight `@anthropic-ai/claude-code-*` platform packages along with the meta package. Binaries are published for `darwin-arm64`, `darwin-x64`, `linux-x64`, `linux-arm64`, `linux-x64-musl`, `linux-arm64-musl`, `win32-x64` and `win32-arm64`.